`USE_BUILTIN_RIPGREP` can be set to `0` in either of two places: your shell environment, or the `env` block of your Claude Code `settings.json`. The settings form looks like this:

```json
{
  "env": {
    "USE_BUILTIN_RIPGREP": "0"
  }
}
```

Either location makes Claude Code use the `ripgrep` package installed on your system instead of the binary it bundles, so install that package before making the change.